`read:analytics` is the API key scope used for Claude usage and cost reporting across a parent organization. It applies to organizations with Centralized Management. The key has to be created at the parent organization level, and it is then used to call the Usage and Cost Analytics API (beta). The result is one report that covers usage and cost across the parent's child organizations.